**Q: We have folders full of near-duplicate files and customers with the same name. Do Anthropic's demos ever show Claude stopping to ask which one is meant?**

A: Several illustrative demos on the Claude product overview page, labeled "Opus High," show exactly that. Asked to roll the H2 budget, Claude notes that v3 of the headcount plan is newer but v2 still carries the contractor lines, and asks, "Which is the plan of record?" Asked to prepare for a call with Meridian, it finds three Meridians in the CRM, points to the health one with a meeting that day, and asks whether the user wants the whole history or only recent changes. For the Northfield QBR, it asks whether to cover Q2 or the quarter in flight, and whose exec team it is for.